A developer already has the Docker polling demo running and now wants to try the version that Modal's compute runs on a webhook. He wonders if he can point both at the environment he has.

He should not. In the Claude Managed Agents self-hosted demos, in `managed-agents/self-hosted-sandboxes` of Anthropic's `claude-quickstarts` repository, an environment is one work queue. A poller and a webhook handler on the same queue would compete for its sessions, so the webhook variants use a different environment from the poller demos.

All five webhook variants (`cloudflare-containers/`, `cloudflare-worker/`, `daytona/`, `modal/` and `vercel/`) share one agent and one self-hosted environment. He creates both by running this command from the `webhook-demo/` directory:

```
ant apply .
```

The `modal/` README then covers deploying, registering the webhook and testing.